Two issues sit in front of Marisol, who coordinates contributors for a Model Context Protocol (MCP) SDK. One is a small fix that a student could handle on a first visit. The other needs someone who already knows how the project's internals fit together. She has been marking both "volunteers welcome", and beginners keep picking the hard one.

The status labels that the MCP SDK tier rules require separate these audiences. `good first issue` means good for newcomers. `help wanted` means contributions are welcome from those familiar with the codebase. Marisol puts `good first issue` on the small fix and `help wanted` on the deeper task. Since an issue takes one status label, she chooses between the two rather than stacking them, and she keeps the exact names that every SDK repository uses.